A new editor has joined Kofi's podcast production team, and he has a few loose ends to tie up in Astravue. The editor needs to be on the project, the mixing task has to wait on the recording task, one task needs a label, and another needs a note explaining a delay.

Each of these has a matching tool in the Astravue App for Claude:

```
astravue_add_project_member
astravue_add_dependency
astravue_add_tag_to_task
astravue_add_task_comment
```

Kofi's editor is added through `astravue_add_project_member`. The link between mixing and recording is a dependency, handled by `astravue_add_dependency`. The label goes on with `astravue_add_tag_to_task`, and the note is posted with `astravue_add_task_comment`. Kofi can ask for all four from his conversation with Claude.